# Runbook: three dashboard readings after turning on threshold compaction

A coding assistant calls `claude-opus-5-6` through the Python SDK with threshold compaction, the Claude Messages API beta that summarizes older context at a token trigger. This runbook explains what its metrics should read from each response.

**Billed tokens.** Source this from the sum of all `usage.iterations` entries. The top-level `usage.input_tokens` and `usage.output_tokens` leave out compaction iterations and total only the others. A request with a `compaction` iteration of 180,000 input and 3,500 output tokens, plus a `message` iteration of 23,000 and 1,000, shows 23,000 and 1,000 at the top level. Its true consumption is 203,000 input and 4,500 output tokens.

**Context size.** Source this from the final entry of `usage.iterations`, which reflects the effective context after compaction. In the same request, that is 23,000 input tokens.

**Cache writes at each compaction.** Some writing is expected, because each summary is new content for the prompt cache. If the system prompt is being re-cached too, the request probably lacks an additional breakpoint; without one, the new summary invalidates the cached system prompt as well. Confirm that the call has this shape, with `cache_control` on the system text block:

```python
client = anthropic.Anthropic()
messages = [{"role": "user", "content": "Help me build a website"}]
response = client.beta.messages.create(
    betas=["compact-2026-01-12"],
    model="claude-opus-5-6",
    max_tokens=16000,
    system=[{
        "type": "text",
        "text": "You are a helpful coding assistant...",
        "cache_control": {"type": "ephemeral"},
    }],
    messages=messages,
    context_management={"edits": [{"type": "compact_20260112"}]},
)
```